Sending artwork to a print shop's website takes two abilities that a merchandise startup's agent lacks: attaching the design file and running a small script on the proof page.

Both are members (actions) of the browser toolset, in beta in the Claude Python and TypeScript SDKs for models such as `claude-sonnet-5-6`, and both start off. The driver class, `MyBrowser`, must implement them. Below, `make_confirm()` is your factory for an approval callable and `url_policy` is your check on `navigate` URLs.

```python
browser = MyBrowser(
    backend,
    configs={"javascript_exec": {"enabled": True}, "file_upload": {"enabled": True}},
    confirm=make_confirm(),
    url_policy=url_policy,
)
```

```typescript
const browser = new MyBrowser(backend, {
  configs: { javascript_exec: { enabled: true }, file_upload: { enabled: true } },
  confirm: makeConfirm(),
  urlPolicy
});
```

TypeScript's `confirm` may be async, returning `Promise<boolean>`. Uploading also requires a `file_policy` (`filePolicy` in TypeScript), to be added to these calls. Enable `javascript_exec` only when egress rules restrict outbound connections to the task's hosts.